A restaurant manager who tinkers with code wants an "employee of the week" GIF for Slack: a background, a circle, a star and a short word. He would rather not work out the corner points of a star by hand.

The slack-gif-creator skill, published in Anthropic's anthropics/skills repository, includes frame helpers, which are convenience functions for common needs, in its `core.frame_composer` module. There are five. `create_blank_frame` makes a solid color background, and `create_gradient_background` makes a vertical gradient. `draw_circle` is a helper for circles, `draw_text` does simple text rendering, and `draw_star` draws a 5-pointed star.

```python
from core.frame_composer import (
    create_blank_frame,
    create_gradient_background,
    draw_circle,
    draw_text,
    draw_star
)
```

These cover each part of his design. He picks one of the two background functions, depending on whether he wants a flat color or a gradient, and uses the three drawing helpers for the circle, the star and the word.